Marisol runs the help desk tooling for a furniture retailer. She has one search index over assembly manuals and another over return policies, and her script picks between them with a growing list of keyword checks that misfire whenever a customer phrases something new.

LlamaIndex's `RouterQueryEngine` fits this job. It sends each user query to one of several available query engine tools, where a tool is a query engine paired with a description of its purpose. The tools can be different indices or query engines over the same documents, or over different documents, so her two collections qualify. The Claude Cookbook notebook "RouterQuery engine", published March 1, 2024, shows the pattern in Python with Claude Opus 5.5 as the LLM:

```python
query_engine = RouterQueryEngine(
    selector=LLMSingleSelector.from_defaults(),
    query_engine_tools=[summary_tool, vector_tool],
)
```

Marisol would list one tool for manuals and one for policies.